**Q: I'm tired of telling Claude to go check the error log. Can a Claude Code plugin make it notice new errors by itself?**

A plugin monitor does that. It is a shell command that keeps running in the background for the whole session, and whatever it prints is delivered to Claude as notifications. Claude can therefore respond to a new log line or a status change without anyone asking it to watch. `tail -F ./logs/error.log` is a typical command. It runs in a shell in the session's current working directory. Review what a monitor executes, because it has your full user permissions and runs outside the sandbox. Monitors also need an interactive session; they don't start with the `-p` flag.